A firm that reviews about 30 non-disclosure agreements a week needs consistent comments, yet its playbooks often sit in shared drives and its know-how stays with senior associates. Restating those standards for every contract is repetitive. The Claude feature that removes the repetition is Projects: after the playbook, templates and term lists are uploaded a single time, each conversation inside that Project draws on them automatically.